**Q: Running agents in parallel is purely a speed trick, isn't it?**

Speed is only one of the benefits Anthropic describes. Its March 2026 article on common workflow patterns for AI agents says parallel workflows, in which multiple agents run independent tasks simultaneously, also enable separation of concerns. Different engineers can own and optimize individual agents independently without their work interfering with each other. Anthropic makes a further claim about results: for complex tasks, handling each consideration with a separate AI call often outperforms trying to juggle everything in one call.